**On-call runbook: when to touch a live agent's task budget**

*Scope.* This runbook applies to agents on the Messages API that use task budgets (beta, header `task-budgets-2026-03-13`) with a supported model such as Claude Opus 5.6. A task budget is the advisory token allowance Claude gets for its whole agentic loop.

**Default: leave it alone.** Set the budget once, on the initial request. The server injects a countdown marker on each request, and Claude regulates itself against that. The marker does not match across requests. Keeping the client-side value unchanged is what preserves prompt caching, the reuse of stored prompt prefixes.

**Alert: cache hits dropped.** Check whether the client lowers `task_budget.remaining` on each follow-up request. Every changed value invalidates any cached prefix that includes it. Loops that resend the full, uncompacted history should omit `remaining`. Code that compacts history itself should update the figure only when it replaces the history.

**Alert: the agent declines work, shrinks it or quits with partial output.** If this began after a budget was added, suspect a budget that is too small. Claude Opus 5.6 and other supported models might avoid starting what a clearly insufficient allowance can't finish. An example is 20,000 tokens for a multihour agentic coding job. Raise the budget before investigating any other parameter.

**Event: the user adds work mid-task.** Changing the budget is allowed. On the next request, send the new value at the top level:

```python
output_config = {
    "task_budget": {"type": "tokens", "total": 128000},
}
```

| SDK | Budget field | Parent field |
| --- | --- | --- |
| Python | `task_budget` | `output_config` |
| Java, PHP | `taskBudget` | `outputConfig` |
| C#, Go | `TaskBudget` | `OutputConfig` |

Expect cache misses after the edit. The budget forms part of the rendered prompt, so cache entries written under the earlier value won't match the new one.